Deciding which Claude model an app should call is best settled with evidence before production code exists. The developer gathers 20 or 30 inputs that represent the real workload, sends them through each candidate model, and scores the results by the use case's own definition of good output. A set that small is sufficient as a starting point. This procedure is called a simple evaluation, or eval.